Marisol, an analyst at an agricultural cooperative, wants an assistant that can look something up online, read a relevant report, check an outside system, and hand back an answer in a set shape. She has read about these abilities one at a time but has never watched them joined in a single agent on Azure.

The on-demand webinar "Claude in Microsoft Foundry: Tool Integrations in Practice" includes a build of that kind of agent. The agent uses tool search to pick the right tool. It searches the web and pulls in a document. It calls an external tool through the MCP connector, and it returns a result shaped with structured outputs. The session builds its workflows from scratch using Claude in Microsoft Foundry hosted on Azure, so Marisol can follow the setup choices from the beginning.